The Tomorrow.io Weather MCP App, a plugin in the Claude marketplace, offers eight widgets, which are interactive visualizations shown in Claude conversations. In the order of its listing, they are Weather Forecast, Weather Summary, Multi-Location Weather, Air Quality Index (AQI), Multi-Location Air Quality, Pollen Forecast, Pollutant Breakdown and Fire Risk Index. Together they cover weather, air quality, pollen and wildfire risk.